To obtain the `applicationToken` for an Enterprise Frontier Safeguards (EFS) platform application on Amazon Bedrock, a company serving Claude to its own customers first needs AWS to be able to vouch to Anthropic that the account is its own. Outbound identity federation does that, and this IAM command turns it on:

```bash
aws iam enable-outbound-web-identity-federation
```

After that, the company starts the application, and the token arrives in the response to this call:

```bash
aws bedrock start-trusted-access-program-account-application \
  --program-identifier anthropic-efs-platform \
  --region us-east-1
```